**Cases where editing the thinking setting does less than expected**

A developer might want to switch from `"adaptive"` to `"disabled"` on the fifth request of a Claude API conversation, or want one thinking setting to reach an advisor as well. Neither works that way. The thinking type can't be altered inside a message thread, which requests use through the `thread` field; only `display` and the beta `block_binding` (beta `thinking-binding-controls-2026-08-01`) may differ between requests. In requests whose `tools` include the advisor tool, only the executor follows `thinking`.